A user of Claude Desktop on third-party (3P) may find **Local sandbox** and **Strict sandbox mode** switched on and locked under **Settings > Code**, with sandboxed shell commands unable to reach any host. This happens where Claude Code's sandbox runs, if the configuration comes from the Enterprise Admin Console, a bootstrap server, or a managed source such as an MDM profile, and leaves the egress allowlist unset. The administrator opens a host to the shell by listing it in `allowedEgressHosts`.